**Go + Vertex: anything special when upgrading the Anthropic SDK?**

*We reference `vertex.DefaultVersion` in one helper, and I figured it would carry over.*

It does not carry over. The Anthropic Go SDK release for Claude API version `2026-10-21` removed `vertex.DefaultVersion`, and it removed `bedrock.DefaultVersion` along with it. Your helper has to stop referring to that identifier, and so does any Bedrock code that names the other one.

The toolchain matters too: that release requires Go 1.25 or later. Confirm the Go version on developer machines and in CI before you bump the dependency, then search the project for both `DefaultVersion` names and remove each use.